"Reset to workspace default" is the new button on a climbing gym chain's admin page for Claude in Slack. The first version drops the field from the request, and nothing resets.

The Claude Tag API (beta, Claude Enterprise organizations only) treats a setting left out of the `settings` object as unchanged. A reset needs `null`, which clears the setting so that the channel or workspace inherits it again. This Update Slack Channel body clears the model and leaves the other five settings alone:

```json
{"settings": {"model": null}}
```

Blank `instructions` are a second way to clear the instructions, so an emptied text box erases them when it is sent. The button needs separate handling for two cases, because the reply mode and a restricted pool follow their own rules for `null`.